**Q: I assume I can just ask for the overnight report in plain words and don't need a special command for Claude for Manufacturing's morning pulse. Is that right?**

Yes. The morning-plant-pulse skill in the Claude for Manufacturing plugin is meant to be picked up from ordinary phrases. Its description lists "run the morning pulse," "do the overnight report," "morning plant pulse" and "update the operations dashboard" as triggers. It also applies when someone schedules the daily production run. Any of these starts the chain that joins last night's exports, computes the production report and updates the site's Operations Command Center dashboard. This fits the plugin's general approach, described in its README: you describe what you need and the right skill picks it up.